"Upload, organize, search, and transform images, videos, and files with AI-powered tools." That sentence is how one Claude marketplace listing sums up the purpose of the server it presents. The images, videos and files are a user's Cloudinary assets, and the listing calls the server comprehensive for managing them. The product described this way is the Cloudinary Asset Management MCP Server, listed under the title Cloudinary Asset Management.